**What comes back after archiving an MCP tunnel?**

*I assumed the Claude API's archive call for tunnels returns an empty body on success. Does it give me anything to log?*

It does. The Archive Tunnel endpoint (`POST /v1/tunnels/{tunnel_id}/archive`) returns a `BetaTunnel` object, which represents the MCP tunnel. An example 200 response with placeholder values looks like this:

```json
{
  "id": "id",
  "archived_at": "2019-12-27T18:11:19.117Z",
  "created_at": "2019-12-27T18:11:19.117Z",
  "display_name": "display_name",
  "domain": "domain",
  "type": "tunnel"
}
```

Both `archived_at` and `created_at` are timestamps, and `type` has the value `"tunnel"`. The example also includes `id`, `display_name` and `domain`. The Tunnels API is in research preview, needs the `anthropic-beta: mcp-tunnels-2026-06-22` header, and may change without a deprecation period.